**Decision guide: a thinking budget or an effort level?**

Claude Platform offers extended thinking, a deprecated mode where each request sets `thinking` to type `"enabled"` with a `budget_tokens` value, and adaptive thinking (type `"adaptive"`), where an effort level controls depth and cost. These questions settle which one to use.

**Are you building on Managed Agents?** Then a budget is not yours to set. `budget_tokens` is accepted only on the Messages API. In Managed Agents, set effort on the agent's model.

**Is the model Claude 4.7 or later?** Choose adaptive thinking. These models answer an extended thinking request with a 400 error.

**Does the model accept both modes?** Adaptive thinking is still the choice. When you want to trade depth against cost, adjust effort.

**Does the model reject adaptive thinking?** If you need thinking from it, extended thinking is the way to get it. The models listed with extended thinking support are `claude-opus-4-5-20251101`, `claude-haiku-4-5-20251001`, `claude-sonnet-4-6`, `claude-opus-4-6` and `claude-mythos-preview`. Appearing on that list does not make extended thinking the preferred mode, since the rule about models that accept both still applies.

**Are you maintaining code that already sets a budget?** Keeping it is reasonable until you can migrate. The move has three parts: delete `budget_tokens`, change the `thinking` type to `"adaptive"`, and select an effort level.

Any case outside the last two questions belongs to adaptive thinking.